**Questions and answers: the AI policy and drift in ai-governance-legal**

These answers concern the ai-governance-legal plugin in Anthropic's claude-for-legal repository and its setup skill, cold-start-interview.

**What does "drift" mean here?**
It is the situation in which a team's practice has moved ahead of its written AI policy. The /policy-monitor skill looks for it by crawling the folder that holds completed AI impact assessments (AIAs), triage results and vendor AI reviews.

**How does the plugin learn where to look?**
Part 6 of the interview, which takes about 1 minute, asks for the folder path or shared drive location where those outputs are saved. It asks separately where the actual AI or acceptable use policy document is, since Claude needs to read it to suggest edits once drift is found. A third question is whether output files have a naming convention, with `AIA_UseCase_YYYY-MM-DD` given as an example.

**What if nothing is being saved yet?**
/policy-monitor still works in direct-query mode, where the user asks something like "we want to start doing X, does our AI policy cover it?" The crawl sweep stays empty until outputs are saved.

**What does Claude take from the policy during setup?**
The skill tells it to extract every commitment and every prohibition. These bind all impact assessments and vendor reviews, and the impact assessment skill has to check new use cases against the stated policy.

**Do the other documents shared at setup play similar roles?**
Yes. Just as the AI policy feeds drift detection in /policy-monitor, a prior impact assessment becomes the template for /aia-generation, and the vendor agreements become the starting playbook for /vendor-ai-review.